A car-wash loyalty app's weekly operations report counts an Access Transparency event as safely logged whenever it arrives with a position number. The developer also wonders what deserves a human's attention.

In the transparency log (beta), that number is `transparency_log_leaf_index`, and it is a pointer, not a proof. Before treating the event as committed, he fetches an inclusion proof from the Compliance API and checks it against the event bytes from the Activity Feed:

`GET /v1/compliance/transparency_log/inclusion?leaf_index={index}`

For an index read off a served event, a `404` is transient. The latest checkpoint, the log's signed commitment to its entries, does not cover that position yet, so he retries after a short delay. The anomaly to escalate is a present index whose inclusion proof still cannot be fetched long after a covering checkpoint should have been published.